**What exactly is a "worker," and what happens if I forget to run one?**

*Setting up self-hosted Claude Managed Agents for the first time. I assumed the server would refuse to start a session, or at least throw something, if a piece was missing.*

A worker is the process that executes tools such as `bash`, and it picks up work by polling the session's environment. Forgetting it produces no error at all. Claude goes on replying, and the session then waits quietly at the first tool call that needs a worker. That silence is the symptom, so when a session hangs at a tool call, check first whether any worker is polling its environment. You don't have to recreate the session: it carries on as soon as a worker runs the pending call.